**The wait tool's `tool_use` block (Claude Messages API, async tools)**

The wait tool, declared in `tools` with type `wait_20261101` and name `wait`, is a tool that the application runs. When a model such as `claude-opus-5-6` calls it, the response has `stop_reason: "tool_use"` and contains a block like this one:

```json
{ "type": "tool_use", "id": "toolu_02", "name": "wait", "input": { "timeout_seconds": 120 } }
```

The block has the same `type`, `id`, `name` and `input` fields as a call to any custom tool. The application answers it, so the waiting happens in the application's code and not in the API.